**Two reasons Claude Code switches transcript saving off**

When Claude Code announces that it is not saving the session's transcript, the end of the warning identifies why. One cause is a variable that has been set, reported as `Transcript saving is off — CLAUDE_CODE_SKIP_PROMPT_HISTORY is set`. The other is a marker that the session inherited, reported as `Transcript saving is off — inherited CLAUDE_CODE_CHILD_SESSION marker`. The names to look for are therefore `CLAUDE_CODE_SKIP_PROMPT_HISTORY` and `CLAUDE_CODE_CHILD_SESSION`.